Quality Review is Phase 6 of the `/feature-dev` command in the Feature Development Plugin (anthropics/claude-plugins-official). Claude is told to launch 3 code-reviewer agents in parallel with different focuses: simplicity/DRY/elegance, bugs/functional correctness, and project conventions/abstractions. It consolidates their findings, identifies the highest-severity issues that it recommends fixing, and presents the findings to the user with three options: fix now, fix later, or proceed as-is. Issues are then addressed according to the user's decision.